**How a new plugin version reaches the Claude directory**

A new version on a listed plugin's page in the Claude directory developer portal begins as a commit. The directory notices that commit, runs validation and a security scan identical to those applied at first submission, and records the outcome as a version entry. No resubmission to Anthropic is involved. What sets this sequence in motion is the developer's push to the branch or tag that the directory tracks for the plugin.